**What's the difference between `resource` and `resource_link` in an MCP prompt message? I want our style guide's text to land right in the conversation.**

Choose `resource`, which is an embedded resource. Under the Model Context Protocol (MCP) specification version 2026-07-28, embedded resources bring server-managed content, such as documentation, code samples or other reference materials, directly into the conversation flow. A `resource_link` does not embed the contents and instead gives the client a URI to fetch. An embedded resource nests its details under a `resource` key:

```json
{
  "type": "resource",
  "resource": {
    "uri": "resource://example",
    "mimeType": "text/plain",
    "text": "Resource content"
  }
}
```

For your style guide, its wording goes in the `text` field.